**`permissions.allow` does not cover protected paths in Claude Code**

`permissions.allow` rules in Claude Code settings files pre-approve tool calls, but they do not pre-approve writes to protected paths, the locations holding repository state and Claude's own configuration. The safety check runs before Claude Code evaluates allow rules from settings. An entry like this one, in `~/.claude/settings.json` or `.claude/settings.json`, leaves the outcome to the permission mode:

```text
Edit(.claude/**)
```

The write is still prompted in `default` and `acceptEdits`, routed to the classifier in `auto`, and denied in `dontAsk`.